Get RBAC Group is an endpoint of the Claude API that retrieves one RBAC Group of an organization. RBAC stands for role-based access control. The caller supplies the group's ID, and the endpoint returns that single group as a `BetaRBACGroup` object. It belongs to the RBAC Groups API, which sits among the beta organization endpoints, and it shares that API's restriction: only Claude Enterprise organizations can use it.